Baseline models anchor most of Anthropic's model-specific prompting guides, each describing how a model differs from one before it:

| Claude model | Compared with |
| --- | --- |
| Fable 5.2 | earlier models |
| Fable 5.1 | Fable 5 |
| Fable 5 | Opus 4.8 |
| Sonnet 5.5 | Sonnet 5 |
| Sonnet 5 | Sonnet 4.6 |
| Opus 5.6 | Opus 5.5 |
| Opus 5.5 | Opus 5 |
| Opus 5 | prior Opus models |
| Haiku 5.5 | Haiku 4.5 |

Fable 5.2 and Opus 5 are compared with a group of models instead of a single one.